**"Engagement survey to action plan" (Claude Academy use case)**

"Engagement survey to action plan" is a Claude Academy use case for HR teams working in Claude Cowork. It is listed as a 10-minute workflow. Claude reads the open-text responses from an employee engagement survey, groups them into themes, and writes a one-page People brief. That brief holds the top themes, supporting quotes for each theme, and a 30-day action plan.